**Can the Claude API's token counting tell me which old reasoning blocks got thrown away? I'd expect them itemized next to the total.**

It can't. Thinking blocks that the API drops, for example under `prefix_mismatch_behavior: "drop_block"` because content before them changed, are simply absent from the token count. The token counting response has no `input_transformations`, the array that names each dropped block by `type`, `path` and `reason`.

That array comes with Messages responses. When you send the beta header `anthropic-beta: thinking-binding-controls-2026-08-01` to a model that supports thinking, the response carries `input_transformations` beside `usage`, with entries like this:

```json
{
  "type": "thinking_dropped",
  "path": "messages.1.content.0",
  "reason": "prefix_binding_mismatch"
}
```

Token counting gives you a total that excludes dropped blocks, and no record of which blocks those were.